How many test conversations are enough before a health coaching assistant meets real people? A quality assurance lead at a benefits vendor is drafting a test plan and wants a reference point. Wondr Health's evaluation of Wonda, its AI coach built on Claude with Blank Metal, gives one. Internal Wondr employees took on personas and put 700+ questions through the system before any real participant met it. Those questions covered three areas: onboarding workflows, human escalations, and specific questions about Wondr content. The staff testing did not stand alone. It ran alongside automated evaluators and two rounds of scored human evaluation. A plan modeled on this would combine role-played questions from staff, automated checks, and repeated human scoring, with escalation treated as its own test area.